Farah, who runs internal tooling at an architecture practice, gets an HTTP 400 back while trying to put a particular release of an add-on in front of staff. She wants to know what stopped it and which release is at fault.

If the response carries `error_code: "scan_failed"`, the Claude API's Plugins resource is reporting that a version did not pass its content scan and so cannot be served. The error's details have the type `ScanFailedErrorDetails`:

```
error_code: "scan_failed"
plugin_version_id: string
```

Farah reads `plugin_version_id` to identify the version that failed. This error differs from `scan_pending` (HTTP 409), which means that the scan is still running and calls for a retry once it finishes. With `scan_failed`, the scan has a result, and the version named in the error did not pass.